Earlier in the afternoon, a teammate told Farah that he had changed where an Anthropic workspace's retained safety data goes. She is drawing the architecture diagram and wants to confirm the destination from Terraform.

The attribute to read is `inference_data_privacy.safeguards_storage` on the `anthropic_beta_workspace` data source of the Anthropic Terraform provider. It says where the data that Anthropic's safeguards systems retain for the Workspace goes, through three nested options: `external`, `internal` and `none`. A recent change may not have taken effect yet, so the value she reads soon after her teammate's edit doesn't prove that data is already going there. Terraform reads the parent attribute only with `efs-2026-10-01` in `betas`.

```hcl
data "anthropic_beta_workspace" "diagram" {
  workspace_id = var.workspace_id
  betas        = ["efs-2026-10-01"]
}

output "safeguards_storage" {
  value = data.anthropic_beta_workspace.diagram.inference_data_privacy.safeguards_storage
}
```